Appending the system prompt is one of the ways to instruct Claude Code, done by passing a CLI flag at session start. The appended text applies only to that invocation and is never compacted. Anthropic rates the context cost as moderate, since it is cached after the first request in a session, and recommends the method for tone, response length and formatting preferences.